The Claude Managed Agents starter kit at ABC Legal, a U.S.-based legal document delivery company, gives each agent its own folder with a standard structure: a JSON config file, a system prompt in Markdown, deployment scripts and operational documentation. A merge into the main branch deploys the agent automatically. To create an agent, a builder clones the repo, copies a starter template and tells Claude Code what the agent should do. Claude Code returns the config, prompt, credential store and memory, so the builder never has to write software.